An advisor checking how much of a household sits in cash sees that share compared with the reference's cash sleeve, plus any known reason for holding it; this entry is called "Cash drag". Sleeves that have moved outside their bands are each named with the size of the breach under "Band breaches". Both entries belong to the Flags list in the drift-analysis template that the portfolio-rebalance-review skill fills in for Claude for Financial Advisors.